**`page` and `next_page` on List Service Accounts**

`page` is an optional string query parameter of the Claude API endpoint `GET /v1/organizations/service_accounts` (List Service Accounts). It takes the opaque cursor found in the `next_page` field of a previous response and returns the page that follows. When `next_page` is null, no more results remain. Requests need an OAuth access token with the `org:admin` scope, as Admin API keys are not accepted.

```
GET /v1/organizations/service_accounts?page=<next_page value>
```